Repository caching applies to repos mounted through the `github_repository` session resource in Claude Managed Agents (beta). That resource type clones a GitHub repo into the session container while the session initializes. Because the platform caches those repositories, a later session that mounts the same repo starts faster. The speedup concerns future sessions using a repository that an earlier session already mounted.